**Decision Guide: Which Kind of `anthropic` Python SDK Upgrade Does Your Project Need?**

Projects that call the Claude API through the `anthropic` Python package face different amounts of work depending on where they start and where they want to end up. Begin by reading the declared requirement and, where an environment is available, printing the installed version with `python -c "import anthropic; print(anthropic.__version__)"`.

**The project is on 0.x and wants 1.x.** Plan for a dependency bump and a round of code edits. The scale is modest: 1.x was designed as a short step from the final 0.x release, with every method keeping its structure and no new pattern to adopt. Part of the work comes from long-deprecated surface that 1.x removed. For an exact account of what changed, rely on the `MIGRATION.md` file in the SDK repository, and prefer it if another guide disagrees.

**The project is already on 1.x.** Skip the dependency bump. The task shrinks to a call-site cleanup, meaning a pass over the code that uses the SDK to fix anything still written for 0.x.

**The project wants 2.x.** Treat this as a different job. The two major versions send different API versions with their requests:

| SDK major version | API version sent |
|---|---|
| 1.x | `2023-06-01` |
| 2.x | `2026-10-21` |

Because the API version changes, moving to 2.x goes through an API-version migration, and the 0.x to 1.x procedure does not cover it. A project that needs to keep sending `2023-06-01` can finish at 1.x.